**`dataframe_to_dict_list` in the Claude Cookbook classification guide**

`dataframe_to_dict_list` is a Python helper in the Claude Cookbook guide "Classification with Claude" (published May 19, 2024). It takes a pandas DataFrame of insurance support tickets and returns a list of dictionaries, each with a `"text"` key and a `"label"` key. The guide applies it to two tab-separated files, `./data/test.tsv` and `./data/train.tsv`, which it reads with `pd.read_csv` and `sep="\t"`.

```python
import pandas as pd

data = {"train": [], "test": []}

def dataframe_to_dict_list(df):
    return df.apply(lambda x: {"text": x["text"], "label": x["label"]}, axis=1).tolist()

test_df = pd.read_csv("./data/test.tsv", sep="\t")
data["test"] = dataframe_to_dict_list(test_df)
train_df = pd.read_csv("./data/train.tsv", sep="\t")
data["train"] = dataframe_to_dict_list(train_df)
```